Weeks ago Hana, a site reliability engineer, scaffolded an experiment with `claude plugin init my-tool`. It still loads in each Claude Code session, and she no longer wants it there.

She has two options. One is to delete the plugin's directory, `~/.claude/skills/my-tool/`. The other is to disable it from her shell, using the name that `claude plugin init` printed when it created the plugin:

```bash
claude plugin disable my-tool@skills-dir
```

The ID can look odd, since Hana never added a marketplace called `skills-dir`. In `my-tool@skills-dir`, the word `skills-dir` occupies the position where a marketplace name would go. It appears there because this plugin loads from her skills directory and not from a marketplace.